**Annotated configuration: the `oauth_exchange` credentials block, key by key**

Some model gateways accept only short-lived tokens. For such a gateway, the settings file of a self-hosted Claude Managed Agents server keeps `inference.provider` set to `gateway` and uses this `credentials` block:

```yaml
inference:
  credentials:
    supplier: oauth_exchange
    assertion:
      url: "https://app.example.com/assertion"
      auth: { type: mtls, cert_file: /etc/callback/client.pem, key_file: /etc/callback/client.key }
    exchange:
      token_url: "https://login.example.com/oauth2/token"
      grant_type: "urn:ietf:params:oauth:grant-type:jwt-bearer"
```

**`supplier: oauth_exchange`** selects a two-step way of getting each token. The two child blocks match the two steps.

**`assertion`** covers step one. The server calls the HTTP callback at `url`, which you build yourself. The callback returns an assertion, meaning a signed statement that is usually a JSON Web Token (JWT).

**`assertion.auth`** controls how the server proves its identity to that callback. The `mtls` type shown above uses a client certificate, with `cert_file` and `key_file` giving the file paths. The alternative is a bearer token stored on disk, which the server reads from a file:

```yaml
auth: { type: bearer_file, token_file: /etc/callback/token }
```

**`exchange`** covers step two. It names your OAuth token endpoint in `token_url`. The server trades the assertion there for an access token, and that access token is what the gateway receives.

**`exchange.grant_type`** is one of only two things that the endpoint gets by default, the other being the assertion. An endpoint that requires more can be served by adding `client_id`, `scope`, `params`, or `auth` to the `exchange` block. An `auth` key placed there belongs to the token endpoint call and is separate from `assertion.auth`, which belongs to the callback call.

Restart your servers after you edit the settings file.